# How to audit a Google Cloud identity connected to Claude Tag

Run these checks on every Google Cloud connection that applies in a Slack channel where Claude uses Claude Tag's federated agent access.

**1. Don't rely on the credential-minting block for MCP.** **Block requests that mint new credentials** is best effort. At a Google Model Context Protocol (MCP) endpoint like `https://bigquery.googleapis.com/mcp`, it doesn't check which tool is called. If the block doesn't refuse the entire service, every tool IAM permits is available to Claude, including those that run commands or create or read credentials. Steps 2 to 4 work together to close this gap.

**2. Review IAM grants.** Neither the federated identity nor its service account should hold `mcp.tools.call`. Look for roles that include it, such as **Owner**, **Editor** and **MCP Tool User** (`roles/mcp.toolUser`).

**3. Review Allowed hosts.** Open **Edit connection** and replace `*.googleapis.com` or `www.googleapis.com` with the host of each service Claude needs.

**4. Review Path prefixes.** In the same dialog, each host should list the REST paths Claude needs, with the API version, as in `/bigquery/v2/`.

**5. Check bucket prefixes for a trailing slash.** A Cloud Storage XML API prefix written as `/example-reports` also matches `example-reports-private`, so correct it to `/example-reports/`. That form doesn't cover a bulk delete to `/example-reports?delete`, and Claude has to delete objects individually.

**6. Limit project reach.** Any project that grants the identity access is reachable, even one outside your organization. Bind a Principal Access Boundary policy to limit this for the permissions Google lists.